A technical writer must explain, in one paragraph, how an approved request turns into a clickable website without anyone deploying it by hand.

In anthropics/riv2025-long-horizon-coding-agent-demo, archived after AWS re:Invent 2025, the harness that runs the agent is a serverless event-driven pipeline, and each step triggers the next. A GitHub issue approved with a 🚀 reaction is found by the GitHub Actions workflow `issue-poller.yml`, which passes it to `agent-builder.yml`. That workflow invokes a Docker container on AWS Bedrock AgentCore, where the agent writes code and commits it. A Git post-commit hook then pushes each commit automatically to the `agent-runtime` branch on GitHub. The push triggers `deploy-preview.yml`, which deploys the app to S3 + CloudFront, and the live preview URL is posted to the issue.